**Skill identity as the registry key in SEP-2640**

Skill identity, meaning a skill's origin and its `SKILL.md` URI taken together, is the key of the skill registry in the illustrative host sketch of SEP-2640 (Model Context Protocol Skills Extension, created 2026-04-23). The name is never the key. Names can collide both within one origin and across origins, so the registry qualifies colliding names for display and keeps both entries rather than dropping one. Since lookups do not depend on the name, a collision has no effect on how a skill gets loaded.